To answer the question "what changed just before onset" during an incident, an investigation needs the recent merges and deploys. Tying a fix to the change that actually happened, and opening a draft PR in cases where the fix is code, depend on the same access. In the claude-tag-oncall plugin, which gives @Claude oncall skills in Slack, these capabilities come from connecting a code host, with GitHub and GitLab named as the examples.